**Asking about a chart or picture that lives inside a PDF**

Some of the information in a PDF is visual: a chart placed between paragraphs, or a photograph on a page. Pulling out only the text would leave that material behind. A developer who needs both the words and the embedded visuals analyzed can send the file to Claude through the Claude API. Embedded images and charts, together with text from across the whole document, fall within Claude's PDF support.